A one-person shop making a tabletop-game rules assistant has no outside organization to try the payment connection with. The developer also asked a friend who works at a hobby store, but that friend is only an ordinary member of the store's Claude organization.

Linked billing on Claude Platform (beta) sets a role requirement: a test user links an organization in which they hold the Admin or Billing role. The friend can't link the store's organization without one of those. The developer has an easier path, because until the app is live, the linked organization can be the very organization that owns the app. They add their own Claude account's email address to the app's **Test users** list and link their own organization. The requests are still charged as real usage, under a monthly spend cap of $50 USD or less.